Kwame, a freelance developer, is filling in an HTTP client's request template to inspect the job queue of his self-hosted sandbox environment. He has the URL ready but is unsure which version strings belong in the headers.

Poll for Work, `GET /v1/environments/{environment_id}/work/poll`, is a beta endpoint of the Claude API. It accepts two optional headers for this purpose: `anthropic-version`, a string, and `anthropic-beta`, an array of `AnthropicBeta` values. Anthropic's example requests, whether sent to the Claude API directly, to Claude Platform on AWS or to Google Cloud (Anthropic managed), all carry the same pair:

```
anthropic-version: 2026-10-21
anthropic-beta: managed-agents-2026-04-01
```

Kwame can copy these two values into his template. For day-to-day operation he needs no template, since the pre-built environment worker in the SDKs and CLI calls the endpoint on its own.